**I want to send Claude Opus 4.6 a pile of app screenshots plus our style guide and get redesigned mockup images back. Will that work, and what size limits apply?**

The input half works and the output half does not. Claude Opus 4.6 accepts text and images as input, so screenshots and a style guide are both fine, but it produces text only. You can ask for a written critique or a detailed description of a redesign, not a rendered image.

Two limits apply. The context window of Claude Opus 4.6 is 1M tokens. The maximum output is 128K tokens on the synchronous Messages API. A higher output ceiling of 300K tokens exists only as a beta on the Message Batches API.